**Q: We work in a fairly specialized field, and I worry a general embedding model won't suit our material. Does Anthropic's embeddings partner have anything more tailored?**

Voyage AI, the company Anthropic names as its preferred provider for text embeddings, does have tailored options according to the embeddings guide in the Claude Cookbooks. The guide describes Voyage's embedding models as "state of the art" and mentions two kinds of specialization. One is models customized for specific industry domains, with finance and healthcare given as examples. The other is models that can be fine-tuned for your company. The "state of the art" description is the guide's own, which it links to a Voyage blog post.